To be tidy, Joaquín made his MCP server for a game studio check each incoming request and hand out its level-design instructions only when the client says it understands them. He also left `resources/list` unimplemented. Teammates on Claude Code v2.1.331 now report missing instructions.

Those instructions are skills served with Skills over MCP, and the check should go. An MCP server should declare the Skills extension (`io.modelcontextprotocol/skills`) and answer `skills/list`, `skills/get`, and `resources/read` even when a request's client capabilities don't name the extension. Claude Code v2.1.332 or later names it on `skills/list` and `skills/get`, while skills from servers other than claude.ai connectors load from v2.1.331.

Joaquín removes the condition and answers the three methods regardless of client capabilities. He also adds a `resources/list` handler, because Claude Code calls that method too. An empty list is enough.